**Invoking a tool on a Streamable HTTP MCP server**

To run a server's `get_weather` tool under Model Context Protocol (MCP) revision 2026-07-28, a Streamable HTTP client posts a JSON body to the server's endpoint, such as `POST /mcp`. Headers declare the content type, accept both JSON and an event stream, and repeat the version, method and tool name:

```http
Content-Type: application/json
Accept: application/json, text/event-stream
MCP-Protocol-Version: 2026-07-28
Mcp-Method: tools/call
Mcp-Name: get_weather
```

In the body, `params` contains `name`, `arguments` and `_meta`. The `_meta` keys are `io.modelcontextprotocol/protocolVersion`, `io.modelcontextprotocol/clientInfo` (with `name` and `version`) and `io.modelcontextprotocol/clientCapabilities`. The JSON-RPC method that makes this a tool invocation is `"method": "tools/call"`.